**I'm starting a fresh project that manages MCP tunnels. A colleague pasted me a snippet that hits `/v1/organizations/tunnels/{tunnel_id}/certificates`. Should I build on that?**

No. Your colleague's snippet calls List Tunnel Certificates, a deprecated beta endpoint of the Admin API that will be removed after a migration window. New integrations should use `/v1/tunnels` on the Claude API.

Two things change along with the path. Send this beta header:

```
anthropic-beta: mcp-tunnels-2026-06-22
```

And authenticate with a WIF token that carries the `workspace:manage_tunnels` scope. The older header value `mcp-tunnels-2026-05-19` and the `org:manage_tunnels` scope belong to the deprecated Admin API endpoint, where they serve existing integrations during the migration window only.